A freelance web developer inherits a client project whose instructions say things like "set up the environment properly" and "run the usual checks". He can't tell what to type. The claude-md-improver skill's CLAUDE.md rubric measures this problem under Actionability, worth 15 points. Top marks go to executable instructions: commands can be copy-pasted, steps are concrete, and paths are real. A mostly actionable file scores 10, one with some vague instructions scores 5, and one that is vague or theoretical scores 0. To rewrite the file, he replaces each loose phrase with the exact command, breaks procedures into concrete steps, and confirms that every path exists. The skill is part of the CLAUDE.md Management plugin in `anthropics/claude-plugins-official`.